A solo developer's meal-planning agent resends its system prompt, tool definitions and growing history on every step of its loop. She wants earlier tokens reused for the whole conversation rather than reprocessed each time.

Prompt caching on the Claude API reuses tokens on subsequent turns. In an agent loop written with the Anthropic Python SDK, she can keep it on throughout by passing `cache_control={"type": "ephemeral"}` as a top-level argument on each turn (`MODEL`, `SYSTEM_PROMPT`, `TOOLS` and `messages` come from her app):

```python
r = client.messages.create(
    model=MODEL,
    max_tokens=2048,
    system=SYSTEM_PROMPT,
    tools=TOOLS,
    messages=messages,
    cache_control={"type": "ephemeral"},
)
```

She can confirm it works through `r.usage.cache_creation_input_tokens` and `r.usage.cache_read_input_tokens`. Caching does not shrink the context window, so bulky tool results stay in it unless she manages them.